Uniqueness is not enforced on the name of an RBAC (role-based access control) Group, so a name alone is not guaranteed to point to one group. In Terraform, that name is read from the String attribute `name`, while the group's ID is read from a separate String attribute, `id`. Both are read-only, and both belong to `anthropic_beta_rbac_group`, a data source of the public beta Anthropic Terraform provider.